The consult rate is the fragile variable in the Claude advisor pattern, in which a cheaper executor model runs the loop and consults a frontier model on hard decisions. Lowering effort can drop a pairing from consulting on most tasks to almost none, and the pairing then scores below the executor alone. Gating the consult well requires a cheap signal. Asking the executor to recognize the hard cases itself demands the very judgment it is missing.